Two outcomes are possible when a user asks Claude to phone someone in their BoldTrail database. In one, BoldTrail connects the call; in the other, it returns the number. The user's call settings decide which of the two occurs. This calling feature is part of the BoldTrail plugin, which links Claude to a user's BoldTrail account.